**When a second attempt carries no reasoning**

A captured Claude API request fails with a 400, and the next attempt contains the same turns minus their reasoning blocks, with nothing noting the removal. A request pair with zero replayed thinking blocks proves nothing about preserved thinking, the validation that models such as Claude Fable 5.2 apply to earlier reasoning, because there is no block to check. An audit should therefore search error handlers by hand for this hidden edit: a retry that strips `thinking` blocks without recording it.